**Mentoring conversation: comparing Claude Sonnet 5 with Claude Sonnet 5.5 on cost**

"Both Sonnet versions show up in Anthropic's 'Optimizing for cost and intelligence' guide," the new engineer said. "Are their dollar figures built on the same prices?"

"For input and output, yes," her lead answered. "Claude Sonnet 5 is costed at $2 USD per million input tokens and $10 USD per million output tokens. The Claude Sonnet 5.5 numbers from the September 24, 2026, runs reuse those two rates."

"And cache reads, the prompt tokens served from the prompt cache?"

"Those September runs price them at Claude Sonnet 5.5's current rate of $0.10 USD per million tokens. The model launched at $0.20 USD, but Anthropic applied the current rate to each run's recorded token counts. Ten million cache-read tokens come to $1.00 at that rate and would have come to $2.00 at the launch price. The $0.10 figure belongs to Claude Sonnet 5.5; cache-read pricing differs by model."

She asked whether the results described the model she would be calling. He said two details mattered. The September 24 runs were made on a pre-release build of Claude Sonnet 5.5. And no attempt in them was answered by a fallback model, so another model's answers are not mixed into those figures.

"Then can I just pick whichever Sonnet looks cheaper per task?"

"Use the comparison to decide what to test. Many of these benchmarks are public, so a model might have seen the tasks in training. That can raise scores and change costs, and the effect needn't be equal for the two models or for different settings. Run Claude Sonnet 5 and Claude Sonnet 5.5 on our own tasks and confirm the difference there."